Someone adding a connector in Claude needs to see who is asking for access and which account is about to be connected. A browser may have been tricked into the wrong account, say by a sign-in link sent over email, so the account's email address has to be visible. The client's name and the host of its `redirect_uri` describe the requester. These three details make up the required content of the permission screen that your authorization server shows in connector sign-up with Claude, which is in beta.